**Oops-proofing question: can a destroyed agent be brought back?**

No. When `terraform destroy` removes an `anthropic_beta_agent`, the Claude Managed Agents agent resource in the Anthropic Terraform provider, the agent is archived permanently. "Archived" doesn't mean recoverable here.

The effect also reaches past the agent itself, because its deployments are archived with it. If one of those deployments has to survive, move it to a new agent first, and destroy the old agent only after that. Doing it in the other order loses the deployment.

Separately, some of the provider's resources have deletion protection, on by default, which makes `terraform destroy` stop with an error while it's on. This agent type calls a beta API.